**Briefing: the Liquid Skills plugin**

Liquid Skills is a plugin listed in the Claude marketplace, at claude.com/marketplace/plugins/liquid-skills. Its subject is Shopify themes, and its marketplace description is a single line: "Liquid language fundamentals, CSS/JS/HTML coding standards, and WCAG accessibility patterns for Shopify themes".

That line names three areas of coverage.

The first is the fundamentals of Liquid, the template language used in Shopify themes and the language that the plugin's name refers to.

The second is coding standards for three web languages: CSS, JS (JavaScript) and HTML. The description writes them together as "CSS/JS/HTML" and treats them as one group.

The third is accessibility patterns tied to WCAG, the Web Content Accessibility Guidelines.

Each area is described with its own noun. Liquid is covered as fundamentals, the three web languages as standards, and WCAG accessibility as patterns. The description closes with the phrase "for Shopify themes", which sets the context for the plugin's coverage.

Alongside the description, the Liquid Skills marketplace listing has an install entry, a "View source" link for the plugin source, and an install count, which the listing showed as 4,475.